Leftover scratch files keep turning up at a spreadsheet-cleanup service. Its Claude agent handles every job in one shared working directory on the company's server, and the developer has added a script that wipes the folder between jobs. He would prefer each job to have its own sandbox.

Claude Managed Agents supports that pattern with self-hosted sandboxes, a beta feature that runs tool execution on infrastructure you control. You can run one sandbox per session, and there are three ways to launch them:

* the Helm chart, on Kubernetes
* a spawn script
* the SDK poller

A team with a Kubernetes cluster would reach for the Helm chart, while this developer, who has none, can choose the spawn script or the SDK poller. In each case the session targets a `self_hosted` environment, which queues it as a work item.